**Why stripping reasoning before a handoff gains nothing**

Removing reasoning from a transcript before handing it to another model might seem like a way to save money, but the API already discards whatever the receiving model can't read and charges nothing for it. Leaving the history intact also preserves an option: Claude Sonnet 5.6 can read its own thinking blocks again once the conversation comes back to it. For any model switch to or from Claude Sonnet 5.6, whether a fallback, a rollback or a router triggers it, keep the complete history in each request.